**Two conditions behind each tool call**

A request has to match what a tool's description says it can do, and the answer has to be absent from the context so far. When both hold, a model such as Claude Opus 5.6 calls the tool. This choice between a tool call and a direct answer is made again on every turn. The Claude API setting that produces the behavior is `tool_choice` with the value `{"type": "auto"}`, which is its default.